**Error codes of Retrieve a Message Batch**

`claude_code_key_creator_not_member` and `organization_on_hold` are error codes that the Claude API's Retrieve a Message Batch endpoint (`GET /v1/messages/batches/{message_batch_id}`) can return. Both come with HTTP status 400, and each appears in the response body as the value of `error.details.error_code`. These two codes are not the only possible failures, since any method of the API, including this one, can also return the general HTTP errors.